Valence Security integrates with the Claude Compliance API to show security teams how Claude Enterprise and Claude Platform are both used. Its view includes users, agents, MCP servers, connectors, and tools. Valence correlates this activity with identities and configurations across the rest of the environment, which helps teams detect risky behavior and remediate exposure. For Claude Platform, the Compliance API provides activity feed events, and conversation content (prompts and model responses) is not included.